**Q: Claude Code is showing me a diff with three options. What does each one commit me to?**

That prompt appears in manual mode, where Claude asks before changing a file. The diff shows the proposed change, and the choices differ in how far they reach:

- **Yes** applies this single change.
- **Yes, and don't ask again for edits** auto-approves file edits for the remainder of the session.
- **No** rejects the change and lets you explain why.

Pick the middle option only when you're comfortable with Claude editing files without further approval until the session ends. To practice reading diffs on something low-risk, ask Claude Code to add a two-line docstring to a function and review what it proposes.